The iMessage channel plugin for Claude Code re-reads `access.json`, its access policy file at `~/.claude/channels/imessage/access.json`, on every inbound message. As a result, policy changes made through `/imessage:access` take effect immediately and need no restart. A change such as the following applies to the next message that comes in:

```
/imessage:access policy allowlist
```